`block[:is_error]` marks a failed tool call among the tool results kept by the Claude API's Ruby SDK tool runner, a beta helper that runs tools for Claude. To test it, loop on `runner.next_message` and break when no message comes back. Take `runner.params[:messages].last`, verify that its `:role` is `:user` and its `:content` is an Array, and check blocks whose `:type` is `:tool_result`. Raise to halt, or log and leave the error to Claude. Exit once `message.stop_reason` differs from `:tool_use`.

```ruby
loop do
  message = runner.next_message
  break unless message

  tool_results = runner.params[:messages].last
  if tool_results && tool_results[:role] == :user && tool_results[:content].is_a?(Array)
    tool_results[:content].each do |block|
      if block[:type] == :tool_result && block[:is_error]
        raise "Tool failed: #{block[:content]}"
      end
    end
  end

  break if message.stop_reason != :tool_use
end
```